Seeing what falls due in the next 14, 7, 3 or 1 days across a law school clinic's active cases, with warnings timed to the clinic's cadence, is the kind of view that `/legal-clinic:deadlines` provides in the legal-clinic plugin from Anthropic's claude-for-legal repository. A student starting a case memo has a different need: an IRAC structure to work within and a list of the research still missing. The plugin supplies that scaffold through `/legal-clinic:memo`, whose default teaching mode is "guide."